Noor works in Claude Code over long stretches and does not want MCP servers sending her off to browser pages. She still wants to fill in ordinary forms herself.

A bash Elicitation hook handles this. Claude Code runs the hook when an MCP server requests user input mid-task, and exit code 2 declines the request. This script declines URL-mode requests, which are used for browser-based authentication, plus any request it can't read, and leaves form requests to the dialog:

```bash
#!/bin/bash
MODE=$(jq -er '.mode // ""') || exit 2

if [ "$MODE" = "url" ]; then
  exit 2
fi
```

If `jq` can't read the input, the script exits 2. A missing `mode` becomes an empty string, so that request goes to the dialog. Noor must install `jq` first, because without it the script declines every request it receives.